"Web Component View: UI Customization and Limitations", a reference in the partner-built Zoom plugin for Claude, recommends an answer pattern for requests to remove default Zoom Meeting SDK buttons. It opens by asking which exact controls the person wants removed and why, separating UX reasons from compliance reasons. For a UX reason, it says to prefer the supported `customize` options, which Component View accepts here:

```js
client.init({ customize: { ... } })
```

Otherwise, it says to set expectations about what is and isn't controllable.